While checking her changes, a first-time contributor from an in-house legal team sees a warning that an instructions file inside a plugin will not be loaded. She considers relocating its text to silence the message.

She should leave it alone. In `anthropics/claude-for-legal`, each `<plugin>/CLAUDE.md` is a practice-profile template and not project context, so it is not loaded as context when the plugin is installed. The `cold-start-interview` skill copies it to this location on the user's machine:

```
~/.claude/plugins/config/claude-for-legal/<plugin>/CLAUDE.md
```

The validation command `claude plugin validate` warns about the file, and the repository's top-level `CLAUDE.md` says that this warning is expected. It also tells contributors not to "fix" it by moving the content into a skill, which is the very change she had in mind.